Work across apps can stop in the Claude for M365 add-in while everything else in the add-in continues to function. One cause applies to organizations that sign in with Claude accounts and have IP allowlisting enabled for Claude: their proxy sends the feature's traffic out through an address that is not on their Claude IP allowlist. Anthropic uses the arrival address of the connection for its check, and the domain being checked is the feature's WebSocket bridge, `bridge.claudeusercontent.com`.